**Answering several tool calls in one message**

If Claude requests four file reads in a single turn, the Python research agent in the Claude Cookbook's context engineering notebook replies with one `user` message holding four entries, placed after the assistant message that made the calls. Turns continue this way until Claude responds without any `tool_use` block (its final answer) or the `max_turns` limit runs out. Every entry names the call it answers in `tool_use_id`, puts the output in `content`, and has the type `tool_result`.

```python
tool_results.append(
    {"type": "tool_result", "tool_use_id": call["id"], "content": result}
)
# after all calls have run:
messages.append({"role": "user", "content": tool_results})
```